Speed and cost sit at one end of a scale on Claude Platform, and capability sits at the other. Moving toward the cheap, fast end gives up some capability; moving toward the capable end consumes more tokens. That scale is the effort parameter, whose values run `low`, `medium`, `high`, `xhigh`, `max`. Before picking one, check two things about the model in use: whether it offers the top two values, since not all models do, and whether its model-specific recommendations depart from the general guidance, since they take priority.